**Do I have to copy the key out of `.env` by hand?**

*First day with the self-hosted Claude Managed Agents quickstart stack. There's a `.env` file, and I'm not sure which value my client wants. We'll try Kubernetes later, too.*

The value is `CMA_SERVER__API_KEY`, and the shell can extract it for you. Change to the directory that holds your `.env` file and run:

```bash
export ANTHROPIC_BASE_URL=http://127.0.0.1:8400
export ANTHROPIC_API_KEY=$(grep '^CMA_SERVER__API_KEY=' .env | cut -d= -f2)
```

The first line gives the official SDK and the `ant` CLI the quickstart server's address, and the second gives them the server API key. Use a terminal reserved for this server, and don't run Claude Code or `docker compose` there, because they read these variables too.

On Kubernetes you set the same two variables, and you must keep the port-forward running.